An office manager approves each line that a desktop agent wants to type into a supplier portal. The developer who built the dialog prints the raw JSON of the action, and a colleague asks whether a character that nobody can see could slip through.

It could. With the beta computer toolset of the Anthropic TypeScript SDK (`computer_toolset_20260801`), the `confirm` callback is asked before each call, and it should show the approver the tool and its input with every invisible character escaped. The model may be relaying screen content, and what the approver reads must be what runs. `JSON.stringify` leaves non-ASCII characters as they are, so the developer escapes them all:

```ts
const escape = (ch: string) => `\\u{${ch.codePointAt(0)!.toString(16)}}`;
const shown = JSON.stringify(ctx.input, null, 2).replace(/[^\n -~]/gu, escape);
```

The dialog displays `shown` next to `ctx.member`, the tool's name, where `ctx` is the `BetaComputerConfirmContext` passed to `confirm`.